**Q: One of my Claude code execution results has no `stdout` field at all, only something encrypted. Is it malformed?**

It is a valid variant. In the Claude Messages API, an `encrypted_code_execution_result` object holds the output and exit code of Python code that Claude ran with the code execution tool, with standard output in encrypted form, and it is sent back in a later request. The `encrypted_stdout` string takes the place of `stdout`. The other fields match the plain `code_execution_result`: `stderr`, a numeric `return_code`, and a `content` array of `code_execution_output` items that each have a `file_id`.

```json
{
  "type": "encrypted_code_execution_result",
  "encrypted_stdout": "<encrypted output>",
  "stderr": "",
  "return_code": 0,
  "content": []
}
```

This object sits in the `content` of a `code_execution_tool_result` block.